**Design Note: Why the Hybrid `Retriever` Accepts New Search Methods**

**Context.** The multi-search RAG pipeline in Claude Academy's "Claude with Amazon Bedrock" course starts with two Python indexes: `VectorIndex` for semantic search with embeddings and `BM25Index` for lexical keyword search. A project may later want another retrieval method alongside them.

**Design.** A `Retriever` class sits in front of the indexes and only coordinates. When a user's question arrives, it passes the question to both indexes, gathers what each returns, and merges the lists with a ranking algorithm. The searching itself stays inside the indexes.

Its setup code depends on an interface and makes no assumption about how many indexes exist:

```python
class Retriever:
    def __init__(self, *indexes):
        self._indexes = list(indexes)
    
    def add_document(self, document):
        for index in self._indexes:
            index.add_document(document)
```

The constructor keeps however many indexes it is given. Adding a document loops over that list, so every index receives each document from a single call.

**Consequence.** The design is modular. A new search method joins the pipeline on one condition: it must implement the same `add_document()` and `search()` interface as the existing indexes, where the first adds a text chunk and the second returns chunks and scores. Candidates include a different embedding model, a specialized domain search, or any other retrieval technique.

With three index objects already created, construction gains one argument:

```python
retriever = Retriever(vector_index, bm25_index, domain_index)
```

**Limit.** A method that exposes a different API does not meet the condition, because the `Retriever` calls those two methods on every index it holds.